Proud of building on Claude, a developer at a karaoke-booth startup names her database instructions `claude-tools`. Her second idea is `Managing_Databases`, matching how she titles wiki pages.

Both break the rules for the `name` field in an Agent Skill's `SKILL.md` frontmatter. The first contains `claude`, one of two reserved words that a name cannot include. The other is `anthropic`, which rules out `anthropic-helper` too. Her second idea fails on characters: only lowercase letters, numbers and hyphens are allowed, so the capitals and the underscore must go.

```yaml
---
name: managing-databases
description: Manages the song catalog database. Use when the user asks to add, update, or look up songs.
---
```

Other valid names in this shape include `testing-code` and `writing-documentation`. A name is also limited to 64 characters and cannot contain XML tags.